A research assistant might spend thirty turns on text and only then need to drive a browser. Planning for that starts at the first Claude API request, because the tool has to be declared in `tools` and then added by reference at the right turn. Writing its definition into a message is not allowed while `inline-tools-2026-09-15` is in beta. The restriction applies to the browser use tool and the computer use tool, the exceptions to tool changes by value.